Lucía is preparing a short talk for a founders' meetup and wants to cite where Anthropic announced that its hosted agents could run on a clock.

The examples bank of the launch-your-agent skill, Anthropic's Claude Code skill for building on Claude Managed Agents, has the reference. According to the bank, the blog post "What's new in Claude Managed Agents", at https://claude.com/blog/whats-new-in-claude-managed-agents, was the June 2026 announcement of two features: scheduled deployments and env-var vault credentials.

Scheduled deployments are what Lucía is after: they let an agent run on a schedule, and the bank says the launch post names a nightly data sync and a daily digest as intended uses. The bank was collected on 2026-06-14 and states that live sources win over it, so she should check the post itself before quoting it.